`watchListeners(onChange)` is a `ListenersManager` method in the TypeScript email-agent demo of Anthropic's claude-agent-sdk-demos repository. Using `watch` from `fs/promises`, it monitors the directory holding listener scripts. Each time a file ending in `.ts` changes, it reloads every listener and passes the new list of configs to `onChange`.

```typescript
const watcher = watch(this.listenersDir);

for await (const event of watcher) {
  if (event.filename?.endsWith(".ts")) {
    const listeners = await this.loadAllListeners();
    onChange(listeners);
  }
}
```